**Can I cap what each employee spends by using Claude Enterprise project tags? Also, I assume the Claude Tag API is where I manage those tags?**

No on both counts. Project tags (beta) are labels on claude.ai projects that classify Claude Enterprise usage and cost in reports. For a spend limit on each member of your organization, the right tool is the Spend Limits API.

The Claude Tag API has a similar name but does a different job: it changes Claude's settings in Slack, and those settings have no connection to project tags. Your systems set project tags through the Admin API's project tag endpoints.